The treasurer of a wildlife charity keeps a spreadsheet of what each donor-newsletter job costs. A volunteer developer fills it with one row per helper agent and a formula that totals the column. Some rows are empty, and the total never matches the figure reported for the job.

With Claude Managed Agents (beta), the number to record for a multiagent session is the session-level `usage.list_cost`, which is authoritative. Each agent runs in its own thread, and a `SessionThread` may report its own `usage.list_cost`, but those figures do not sum to the session total for two reasons. The session figure additionally includes session running time, and every figure is rounded independently.

The empty cells are expected too: `stats` and `usage` are optional on a `SessionThread`. The developer should replace the formula with the session's `usage.list_cost` and treat the per-thread rows as a partial breakdown.